**I assumed that anything my PHP client can list from a Claude Tag Bundle, it can also edit or remove. True?**

No, being visible and being editable are separate. The Claude Tag API, which is in beta and limited to Claude Enterprise organizations, returns a `read_only` Boolean on every Bundle credential. PHP and Java call it `readOnly`; C# and Go call it `ReadOnly`. When it's `true`, each operation behaves like this:

| Operation | Result |
| --- | --- |
| Read | Works |
| Update | `400` with `credential_read_only` |
| Delete | `400` with `credential_read_only` |

Deleting and recreating the credential through the API isn't a workaround, because the delete is refused as well. People change and delete these credentials in claude.ai, so have your code skip entries where `readOnly` is `true` and report them for someone to handle there.